# Design note: a weekly improvement loop for Claude Tag skills

**Goal.** Corrections that people give Claude Tag in a channel should end up in the organization's skills, the instructions that teach Claude its tools and processes. The skills live in an auto-syncing GitHub repository registered as a plugin marketplace.

**Access.** Claude needs write access to propose anything. An admin grants it at `claude.ai/admin-settings/claude-tag` by opening a bundle on the **Bundles** tab under **Claude's access**, selecting **Add** and then **Repository** in **What's in it**, and picking the skills repository. The prerequisite is that the Claude GitHub App is already linked to the GitHub organization.

**Trigger.** Write access alone produces no proposals, because Claude Tag won't open skill pull requests unprompted. The design uses two prompts. A routine, meaning a recurring instruction, gathers the week's corrections into a single pull request:

```text
@Claude every Friday, review what you got wrong in this channel this week and open one PR to the skills repo with the fixes.
```

For a lesson that should stick right away, anyone can ask directly in the channel:

```text
@Claude that worked. Open a PR to the skills repo so the Datadog skill includes that query pattern.
```

**Control.** Each proposal appears under the Claude GitHub App identity with a link to its originating thread, and a person decides whether it merges. Admins can require a second approval on Claude's pull requests so that no change lands on the default branch without a person approving it.

**Rollout.** A push to the default branch syncs the updated plugin to the organization automatically. The revised skill is used by the next new thread in any covered channel.